`scope_reasoning` is a required string in the NCR contract of Anthropic's claude-for-manufacturing plugin. It explains why a nonconformance report (NCR) uses its suspect scope and not a narrower one, so that the reasoning is shown and never just the number. The contract treats the question of whether a cause is a one-off or run-wide as an explicit judgment with a stated assumption. The consuming skill, `root-cause-capa`, needs that judgment because run-wide and single-part causes point at different root causes.